An account executive named Devon has a meeting next week with a prospect who has ignored three cold emails. He suspects one of his company's partners already works with that prospect, and he wants to find out who, ideally while chatting with Claude.

The Crossbeam plugin in the Claude marketplace addresses this. According to its listing, the Crossbeam MCP Server lets Claude securely access a user's partner and account data and surfaces three things directly in chat: overlaps, partner activity and warm paths. For Devon, the warm paths and overlaps are the relevant parts, and partner activity adds context before the call. He would connect his Claude workspace to Crossbeam with the listing's "Add to Claude" button and then ask about the account in the conversation.